# A developer's FAQ: where to bring work to Claude

**I want to code in the checkout on my machine. Is Claude Tag the tool?**
Claude Code is the fit. It works in your terminal or IDE, uses your local credentials and filesystem, and shows the work to you alone.

**Then how does Claude Tag change code?**
Claude Tag, which is Claude in Slack, clones GitHub repositories into the session's sandbox and edits them there. The changes return to GitHub as a branch or pull request.

**When is Claude Tag preferable to Claude Code or Cowork?**
Pick it for shared work that the team should see and steer. It runs in Slack channels on service-account credentials that an admin sets per channel, and every channel member sees the work.

**If I ask in a one-to-one DM, is the pull request under my name?**
No. A one-to-one DM runs the same engine on your own claude.ai account with your own claude.ai connectors, and the work is attributed to you, but pull requests are the exception. The Claude GitHub App authors them from DMs too. One-to-one DMs are best for personal tasks on your own data.

**Three of us need help and have no channel. What then?**
A group DM covers shared work among a few people. Claude uses the connections an admin set for the workspace and the organization, and attribution goes to the agent's own accounts.

**I only need to research a topic and draft a proposal for myself.**
That is what Cowork is best for. It runs in claude.ai chat with your personal OAuth connectors, and you are the only one who sees the work.